Cache reads that stay at zero across a multi-call loop on the Claude API call for a look at the code that assembles each request. Does it rewrite the `system` prompt from call to call? Does it shuffle or shorten the `tools` list? Does it edit, cut or reorder messages from earlier turns? Any of these commonly defeats prompt caching. Confirm also that a cache breakpoint is set at all. These are the checks that `/claude-api latency-optimize` makes when a developer says caching isn't working.